**Medical images and oversight rules for Claude vision**

Claude vision can analyze general medical images, yet Claude models such as Claude Opus 5.6 are not designed to interpret complex diagnostic scans, CTs and MRIs being examples. Nothing Claude outputs replaces professional medical advice or a professional diagnosis. A broader rule covers every field: Claude's image interpretations should always be reviewed and verified carefully, above all in high-stakes uses. Tasks that call for perfect precision or involve sensitive image analysis must not be given to Claude without human oversight.